Anthropic's article "Optimize code performance quickly" (October 6, 2025) names two limits of profiling, the practice of measuring where an application spends its time. First, profiling reveals where the time goes but not why specific code paths are inefficient. Second, profiling in production requires careful sampling so that it does not hurt performance further. The article says the result is data that points to slow functions without clear optimization paths.